Hundreds of thousands of related cells, spread across multiple sheets, can make up one financial model, and an AI agent working on it does not get the scaffolding that coding agents typically have. The agent must handle data extraction from documents, formula creation across interconnected cells, error detection, and model auditing. To finish or audit such a model, it needs accuracy plus a grasp of how the sheets relate. For these reasons, Anthropic's case study of Fundamental Research Labs' Shortcut describes spreadsheet tasks as deceptively complex for AI agents.